To see a finished result of the bootstrap process in Anthropic's `data` plugin, a reader can look at a worked sample built around a made-up online retailer named "ShopCo" that runs on Snowflake. The sample presents the kind of skill that comes out at the end of that process. It ships with the `data-context-extractor` skill as `references/example-output.md`, inside the GitHub repository anthropics/knowledge-work-plugins.